Lena, a bootcamp student working in a WSL session, ran `/code-review` and got a list of findings. She suspects a couple don't apply, and she wants to judge each one while looking at the code it refers to.

The **Code review** card in Claude Desktop's Code tab has a button for this. The card shows up in local, SSH, and WSL sessions. Clicking **Walk through in changes** opens the diff view, where Lena steps through the findings one by one.

When a finding concerns code in the current diff, it's displayed at its line. There she has two choices: click **Fix this one** to have that single finding handled, or dismiss it. This way she accepts the useful suggestions and skips the ones she disagrees with.